A project manager's assistant tool needs a readable record of who said what in each Zoom call before anything can be summarized. The developer building it wonders where the speaker's name and the time come from.

The meeting summarization example in the partner-built Zoom plugin's RTMS skill gathers them in `onTranscriptData` on the `@zoom/rtms` client. It decodes the buffer as UTF-8 text, takes the speaker from `metadata.userName` and turns the timestamp into a `Date`:

```javascript
const transcripts = [];

client.onTranscriptData((buffer, timestamp, metadata) => {
  const text = buffer.toString('utf8');
  transcripts.push({
    speaker: metadata.userName,
    text: text,
    time: new Date(timestamp)
  });
});

const fullTranscript = transcripts
  .map(t => `${t.speaker}: ${t.text}`)
  .join('\n');
```

When a summary is due, the stored segments are mapped to `speaker: text` lines and joined with newlines to form the full transcript. The time is kept on each segment but is not part of those lines.